**Polling instead of blocking for MCP task results**

Blocking on a task's result and listing tasks both went away when revision 2026-07-28 of the Model Context Protocol (MCP) specification redesigned tasks as the `io.modelcontextprotocol/tasks` extension. The methods dropped were `tasks/result`, which blocked, and `tasks/list`. A client using the extension checks on a task by polling, which is done through `tasks/get`. When input has to travel from the client to the server, the method for that is `tasks/update`.